A recruiter keeps returning to a thread where Claude is compiling interview schedules, unsure whether the silence means progress or trouble.

Claude Tag posts a new reply when it needs a person or has a result. That covers three cases: a question, a problem it cannot solve alone, and the finished work. Questions deserve prompt attention, because Claude waits for the answer. If it asks which hiring panel to schedule first, it holds until the recruiter replies.

Quiet in the thread usually means Claude is working. When the work gets blocked, Claude usually says so in a reply and does not simply go silent. The recruiter can turn to other things and respond when a new reply appears.